Natively on the Claude Developer Platform and in Microsoft Foundry are the two places Anthropic named, in an update dated December 4, 2025, where Claude Haiku 4.5 could now return responses conforming to a developer's JSON schemas or tool definitions. That update marked the arrival on Haiku 4.5 of structured outputs, which had launched three weeks earlier for Claude Sonnet 4.5 and Claude Opus 4.1.